An IT administrator sees the helpdesk agent fail on two subscriptions and cannot decide whether to fix a name or grant access. The error codes of the MCP Events extension (SEP-3415, created 2026-10-05, status Final) answer that.

`NotFound` (`-32023`) means a referenced entity does not exist: an unknown event name, or no subscription matching the key on `events/unsubscribe`. The method implies which, and `data.kind` (`"event"` or `"subscription"`) MAY disambiguate.

`Forbidden` (`-32024`) means the authenticated principal, the identity making the request, is not permitted for this combination of event and arguments, or its access was revoked:

```json
{"code":-32024,"message":"Forbidden","data":{"reason":"Access revoked"}}
```

She checks the event name for the first error and permissions for the second. Both numbers were provisional until the SEP's acceptance, and the current MCP specification is authoritative.